**On-call runbook: odd replies from the Rust summarizer**

This runbook covers a service that calls the Claude API with the Rust SDK (the `anthropic` crate, in beta). Its handler branches on why each reply ended:

```rust
use anthropic::types::messages::StopReason;

match message.stop_reason {
    Some(StopReason::Refusal) => eprintln!("Refused: {:?}", message.stop_details),
    Some(StopReason::MaxTokens) => eprintln!("Cut off: raise max_tokens"),
    _ => println!("{}", message.text()),
}
```

**Log line "Cut off".** The reply hit its token limit and is incomplete. Increase `max_tokens`, the third argument of `MessageCreateParams::new`.

**Log line "Refused".** The value printed after it is `message.stop_details`, which is where to look for information on a refusal. A refused reply must not be added to the conversation.

**Doubt about cache hits.** The service calls `params.cache_control(CacheControl::ephemeral())`, so prompt caching extends up to the last cacheable block of the request, with no individual block marked. Print `message.usage.cache_read_input_tokens` to see how much input came from the cache.

**A `fallback` block in the content.** This applies to the code path that enables server-side refusal fallbacks, a beta feature that moves a refused request to a fallback model. The block is recognized by `block.kind() == "fallback"`. Thinking and tool calls that come earlier in `message.content` were produced by the model that refused. Verify that the handler strips them before it reaches `tool_uses()` or `add_message()`, and verify that it does not strip the `fallback` block along with them, because that block has to stay.